# Code review: a script that manages Claude Tag Bundle plugins

The script calls Update Bundle Plugins in the Claude Tag API (beta header `experimental-claude-tag-2026-10-21`, Claude Enterprise only) to manage the plugins a Bundle holds. IDs shown are placeholders.

**1. Extra field**

```json
{"plugin_ids": ["<a>", "<b>"], "instructions": "Be brief."}
```

This returns `400`. The body allows nothing but `plugin_ids`, and instructions belong in Update Bundle.

**2. Reset step**

```json
{}
```

Omitting the field changes nothing. Clearing takes an empty list or `null`, so send this:

```json
{"plugin_ids": []}
```

Ports to other clients use `List.of()` in Java, `[]string{}` in Go and `--plugin-id '[]'` in the CLI. The field is named `pluginIds` in Java, `PluginIDs` in Go, `PluginIds` in C# and `pluginIDs` in PHP.

**3. Reordering step**

With `<a>`, `<b>` stored, the script sends:

```json
{"plugin_ids": ["<c>", "<b>", "<a>", "<c>"]}
```

The result is `<a>`, `<b>`, `<c>`. The repeat is ignored, kept plugins stay in their existing order, and additions follow in sent order. An update cannot reorder plugins.

**4. Partial success assumption**

The script assumes valid additions survive when one fails. They don't: if `<c>` fails a condition, the response is `400` with `plugin_not_available` and nothing is stored. Only `<c>` is checked, since the Bundle already holds the others. An organization with restricted changes might not be able to add plugins at all.

**5. ID lookup**

The script reads one page from the Plugins API. That list is paginated, so fetch every page. Note in the script's requirements that the Plugins API is unavailable where HIPAA readiness is enabled.